**What inputs do I actually need to check in my MCP server? I figured schema validation on the riskier tools would cover it.**

That falls short of the input validation practices in the best practices reference of Anthropic's mcp-builder skill (anthropics/skills on GitHub). Schema validation, with Pydantic or Zod, should apply to all inputs, not only some tools, and it is one of five measures. You should also sanitize file paths to prevent directory traversal, validate URLs and external identifiers, check parameter sizes and ranges, and prevent command injection in system calls.